Nine instrument categories have native allotropy parsers listed for conversion to Allotrope format: solution analysis, flow cytometry, electrophoresis, chromatography (HPLC, LC), qPCR/PCR, ELISA/immunoassay, plate readers, UV-Vis spectrophotometry and cell counting. Within a category, an instrument appears next to its file types and its value in the allotropy library's Vendor enum, for example `FLOWJO` with .wsp files. This grouping comes from the reference on supported instruments for the instrument-data-to-allotrope skill in Anthropic's Bio-Research plugin.